For questions about a Maryland address, parcel, or geography, Claude can call read-only lookup tools named `lookup_parcel`, `lookup_environmental`, `lookup_historic`, `lookup_natural_resources`, `lookup_vacancy_notices`, and `lookup_neighborhood_indicators`. Utility tools sit beside them: `geocode_address`, `get_statistics`, `list_filter_options`, and `get_data_sources`. All ten are among the more than 20 tools on the MCP server of Maryland Community Compass, the neighborhood development platform of the State of Maryland.